Agent Skills is an open standard that gives AI agents specialized knowledge and workflows. On Oct 22, 2026, Anthropic announced in a changelog entry on claude.com that it had donated the standard to the Agentic AI Foundation, which sits under the Linux Foundation. The entry was titled "Agent Skills moves to the Agentic AI Foundation."